If the value `CC-4410` shouldn't appear in request logs, a Claude Platform report can't use a project tag filter, because filters put their values in the URL. The alternative in the Usage and Cost Analytics API (beta header `analytics-usage-cost-2026-08-24`) is to ask for a row per tag value and read the `CC-4410` rows from the response. This hides only the value, as the URL still carries the tag's key. It also brings the request under the grouping limits on range and tag count. The form to send is `group_by[]=tags.claude_project[cost_code]`.